While debugging a speedrun leaderboard, an agent starts the development server in the foreground, and the whole job stalls. After a restart it dumps the full run history table into the conversation.

Anthropic's orchestration mode example for the Claude API (Python SDK) puts two limits on each call to its locally run, unsandboxed `bash_20250124` tool. The first is time: `subprocess.run` receives `timeout=BASH_TIMEOUT_SECONDS`, set to 60, and expiry comes back as an error result. The second is size: `TOOL_RESULT_MAX_CHARS` is 8000, which keeps a runaway command from flooding the context window.

```python
except subprocess.TimeoutExpired:
    return f"command timed out after {BASH_TIMEOUT_SECONDS}s", True
output = (proc.stdout + proc.stderr).strip() or "(no output)"
if len(output) > TOOL_RESULT_MAX_CHARS:
    output = (
        output[:TOOL_RESULT_MAX_CHARS]
        + f"\n(truncated at {TOOL_RESULT_MAX_CHARS} chars)"
    )
```

The `True` is the function's `is_error` value. The cut applies to stdout and stderr combined and stripped. Commands still run with the launching process's permissions.